**Q: My backend is written in Go. Is there an official way to call Claude from it, and does it matter which Go version I'm on?**

Yes, use the Anthropic Go SDK, a library that gives Go applications access to the Claude API. The toolchain version does matter: the library requires Go 1.25 or later, so a project on an older release has to upgrade first.

Two design choices shape how you use it. Cancellation is context-based, so a call such as `client.Messages.New` takes a `context.Context` as its first argument. Configuration uses functional options, which are functions passed as arguments, as in `anthropic.NewClient(option.WithAPIKey("my-anthropic-api-key"))`.